Suppose a Claude refusal stopped partway, leaving some text that ends in whitespace followed by a `tool_use` block. To continue it on another model in Python, keep everything except the tool call with `blocks = [block for block in content if block.type != "tool_use"]`. If the last remaining block is text, replace it with a trimmed copy:

```python
blocks[-1] = blocks[-1].model_copy(update={"text": blocks[-1].text.rstrip()})
```

Then place `{"role": "assistant", "content": blocks}` after the original messages and send the refusal's credit token with them. The result is the continuation, the first retry in recovery for fallback credit (beta header `fallback-credit-2026-07-01`).